**Timeline of a feature in the Anthropic SDK for Rust**

A feature in anthropics/anthropic-sdk-rust passes through these stages under the repository's `CLAUDE.md`.

**Planning.** Each PR makes one logical change, so a large feature becomes stacked PRs. They target the default branch: `main` in the public repository, and elsewhere whatever `gh repo view --json defaultBranchRef` shows.

**Coding.** A new sibling takes the shape of existing ones. Shared helpers are extended instead of copied, one-caller helpers are inlined, and extracting a helper means moving all existing callers in the same PR. Generated types win over hand-written copies, as generated constants do over string literals where the language has them. Code that passes through what it doesn't handle avoids a complete list of generated fields, variants or names. A list needs a tripwire test, which compares it with the generated type, only where a missed member would cause a bug.

**Tidying.** Names state meaning, not construction, and small internal helpers sit at the bottom of a file ordered by importance. Comments are absent by default, or a line or two on a non-obvious why, and never cover history, tracked work, other SDKs or what the code already says. Public API has a current doc comment. Documentation goes to the docs site, the only documentation link in `README.md`.

**Requesting review.** A rebase comes first, because a stale base shows unrelated changed files. The description explains the problem, the change and the evidence that it works, and gives the measured number behind any new cache. It lists new public names, parameters and options, and flags behavior and wire-level changes, breaks in hand-written API, divergence from other SDKs and anything unverified. Behavior changes are ported with sibling PRs linked, or explained as language-specific.

**Later.** A scope change updates the description. A replaced PR is closed with a link to its successor.